**Worked example: following one epic through Canopy**

This example applies the build plan for Canopy, a JIRA-like project management application, found at `prompts/canopy/BUILD_PLAN.md` in Anthropic's archived repository anthropics/riv2025-long-horizon-coding-agent-demo. The issues and hours are illustrative.

A team creates an epic, which the plan defines as a special issue type, and links three issues to it: a story, a bug and a task. Issue types are color-coded, so the epic shows purple `#9B59B6`, the story green `#40916C`, the bug terracotta `#BC6C25` and the task blue `#2196F3`. A sub-task would be gray `#8896A6`. Priority colors draw on largely the same set: Highest is terracotta, High is amber `#E9C46A`, Medium is green, Low is blue and Lowest is gray.

In the backlog, the team groups issues by epic (assignee and priority are the other groupings). Dragging the bug upward reorders it by priority, and dragging it into a sprint plans it. The backlog also supplies bulk selection and actions, story point totals, and sprint sections that show capacity.

Next comes time tracking, which accepts formats such as "2h 30m", "1d" and "3h". The team sets an estimate of "1d" on the story, then logs "3h" on the story and "2h 30m" on the bug. The remaining estimate is calculated. Time on an epic is the total from its children, here five and a half logged hours. Time reports are specified per issue, per sprint and per user.

The epic's progress is likewise computed from its child issues. The team can locate it on the roadmap view's timeline, recognize it by its epic color, and read aggregate stats in its summary panel.